**Q: I pasted a fresh OAuth access token into my `anthropic_beta_vault_credential` config, and Terraform doesn't seem to notice anything changed. What am I missing?**

The version number. In the Anthropic Terraform provider, `auth.mcp_oauth.access_token_wo` holds the OAuth access token sent to the MCP server, and it is a sensitive, write-only string. Terraform never stores it, so it has no way to tell that the value is different. Set `access_token_wo_version` to any number, and change that number each time the token changes. The change sends the configured token to the API in place. Update `expires_at` at the same time, or the new token keeps the old expiry.

```terraform
mcp_oauth = {
  access_token_wo         = "new-access-token"
  access_token_wo_version = 2 # was 1
}
```